Each night, a scheduled job at a solar-panel quoting company is supposed to adjust workspaces in the firm's Claude Console organization. So far a developer has been logging in by hand and pasting a short-lived credential into the job's settings, which stops working once it expires.

Signing in with the `ant` CLI is the route meant for a person at a terminal. Because the platform running this job has an identity provider, the fitting route is Workload Identity Federation (WIF). An admin creates a federation rule that grants the `org:admin` scope, and the job gets its token through that federation. The token is short-lived, acts as a service account, and reaches the whole organization. With only `org:admin`, it can't call Claude.

If the job's platform had no identity provider, a Console Admin API key would be the credential that fits.